IMPORTANT and ALL CAPS emphasis in Claude Code instructions is a leftover workaround. Older Claude models sometimes needed it, but current ones follow a plainly worded line, and piling on emphasis mostly makes Claude over-apply the rule. Two better fixes exist. A rule that can't bend belongs in a hook or a deny rule, which Claude Code itself applies instead of leaving the decision to the model. A line that gets lost in a long file signals that the file needs to be shorter.